New sales hires at a software firm keep getting stumped by product questions on live calls, and their trainer wants to know how other companies have handled it. Assembled, the support operations company behind Assembled Assist, used Claude internally for this. Co-founder John Wang said in Anthropic's case study that Assembled used Claude extensively to help train its sales team on the product, and that early on the sales team used the Claude Slack bot to answer product questions during sales calls. Wang said this was so effective that Assembled went on to offer all employees a monthly LLM (large language model) budget. Employees can choose any AI model, but according to Wang, "many prefer Claude for its natural, empathetic interactions."